**Q: Quick one: is there a way to make a Claude Platform on AWS call run its inference in one particular geography?**

Use the `inference_geo` parameter. On Claude Platform on AWS it pins inference (the step where the Claude model runs on your input) to the geography you specify. The parameter is set per request, so include it on each call that should be pinned.

This helps to know because Anthropic operates the service and its subservices might change without notice. Also, for workspaces created before September 18, 2026, 00:00 UTC, Anthropic might run inference outside AWS. Setting `inference_geo` on a request is how you state where its inference should happen.